Someone who needs a one-pager, an interactive prototype or another piece of visual work can get it by describing it to Claude in conversation. The result can be edited on a canvas and draws on the person's design system (brand colors, typography and component patterns). This capability is offered as an artifact template, so it can be reached from the Artifacts tab, from Claude Code or from any chat. Its name is Claude Design.